**Pre-launch checklist: a nightly Spend Limits API export over raw HTTP**

Run through these checks before scheduling a job that calls the Claude Enterprise Spend Limits API without an SDK. The API requires an Enterprise Admin API key and is closed to Claude Platform (Claude Console) organizations.

1. **Headers.** Each request carries `anthropic-version`, along with the key in `x-api-key`.
2. **Throughput.** The organization gets 60 requests per minute, and all eight endpoints draw on that one allowance. An export that runs beside another tool calling the same API shares it with that tool. Anything beyond the limit comes back as 429 Too Many Requests.
3. **Paging.** Two endpoints are paginated: `GET /v1/organizations/spend_limits/effective` and `GET /v1/organizations/spend_limit_increase_requests`. A response holds at most `limit` rows and a `next_page` value. That value is an opaque cursor, so the job copies it untouched into the `page` parameter of the following call and stops once `next_page` is `null`.
4. **Stable filters.** A cursor belongs to the filters that produced it. Sending an old cursor after altering `user_ids[]`, `period[]`, `status[]` or `actor_ids[]` yields a 400 with the message "cursor does not match current query parameters". New filters call for a new sequence that begins at the first page.
5. **List encoding.** A parameter with several values is written once per value, with `[]` after its name:

```text
user_ids[]=user_01AbCdEfGh&user_ids[]=user_01JkLmNoPq
```

6. **Error logging.** Failures use the standard Claude API error shape. The job records the `request_id` found in the response body, since that is the value to quote when contacting support.